**Logging a paused turn and finding no signature**

A developer inspects a turn on `claude-opus-5-6` that paused while the model was still thinking and notices that the unfinished block lacks a signature. This is expected behavior and doesn't point to lost data. The signature comes later, once the block is complete. The rule applies when thinking is used together with the Resumable Messages beta, and the unsigned item is an incomplete `thinking` block.